Given the ID of one Amazon S3 storage destination, such as `estrg_01SDCCSbTxrXDpWc1phhtcfK`, you can look up whether it is `pending_configuration`, `available`, `active`, or `draining` in the Enterprise Frontier Safeguards beta. Use the same Admin API credentials as when setting up customer-owned storage. In the Python SDK, the method that does the lookup is `client.beta.organization.external_storage.retrieve`:

```python
client = anthropic.Anthropic()

storage = client.beta.organization.external_storage.retrieve(
    "estrg_01SDCCSbTxrXDpWc1phhtcfK"
)

print(f"status: {storage.status.type}")
```